The report from Claude Code's `/insights` command, which analyzes your recent sessions on this machine, can carry an extra estimate about auto mode: how many permission prompts auto mode could have handled across those sessions. Two conditions apply. Auto mode has to be available to the session, and your recent sessions have to have run mostly without it.